**Q: If I send earlier thinking blocks back to the Claude API, Claude always uses them, right? I sometimes edit my system prompt mid-conversation.**

Not under preserved thinking. That feature sets two conditions, and both must hold before Claude uses thinking blocks from earlier turns. First, the current model must be able to read the blocks. Second, nothing before them may have changed, which covers the system prompt, the tools and the earlier messages. Editing your system prompt breaks the second condition.

On-demand compaction, the Messages API feature that replaces earlier messages with a summary when your application asks, is a special case. On models with preserved thinking, the thinking blocks in turns you keep after that compaction can stay valid, subject to stated conditions.